A local HTML test passes, yet the integration fails once it is in a hosted environment. Or the login popup finishes and the session never reaches the embed. The Zoom plugin's "Forum-Derived Top Questions (Contact Center)" file names both symptoms as common Developer Forum asks about Zoom Contact Center, and groups them under the heading "Smart Embed Login/Origin Problems".